**Design note: timing, redraws and the cursor in Claude Code's screen reader mode**

Screen reader mode prints labeled lines that a screen reader such as NVDA or VoiceOver reads in order. Several of its behaviors govern when text is written and where the terminal cursor rests.

*Startup.* The first line confirms the mode, for example `[Screen Reader Mode: on via env]`. A 3-second pause follows before the prompt is drawn, so the screen reader can finish that line. A press of any key cuts the pause short, and `CLAUDE_AX_STARTUP_QUIET_MS` (an environment variable, Claude Code v2.1.217 or later) sets another length.

*Redraws.* Unchanged content isn't drawn again, and progress spinners become static text. The output is flat throughout, with no box-drawing characters for interface chrome and no cues carried only by color.

*One-time announcements.* Cycling permission modes with `Shift+Tab` prints the new mode, such as `[accept edits on]` or `[plan mode on]`, exactly once; subsequent redraws leave it out. Changes made by command, such as `/plan`, produce no announcement.

*Cursor position.* The terminal cursor sits on the input caret, which makes the read-current-line command speak the prompt under edit. Typing or pressing `Backspace` at the end of the input line outputs just the changed characters, so only those are echoed.

*A side effect.* Claude Code moves the terminal cursor back to the prompt each time it writes new text. A screen reader that follows the cursor therefore pulls you away from earlier output you were reading. The remedy is on the screen reader's side: turn off cursor following. NVDA users toggle it for the review cursor with `NVDA+6`.